Keeping people from reaching a personal or otherwise non-corporate instance of Claude while they are on an enterprise network is the job of a feature called network-level access control. Anthropic pairs it with IP allowlisting under the heading of network controls. Both are part of Claude Enterprise, the product through which an organization deploys Claude to its workforce with admin controls for IT and security teams.